**How to research a move to Claude Fable 5.2**

A team whose application was built for an earlier Claude model can gather what it needs from four Claude Platform pages.

1. **Find the migration guide.** Claude migration guides are written one per model. The page at `https://platform.claude.com/docs/en/about-claude/models/migration-guide.md` lists them, so the job there is to pick out the guide for the target model and fetch it next.

2. **Read what changed.** Capabilities, API changes and availability for Claude Fable 5.2 are described at `https://platform.claude.com/docs/en/models/fable-5-2/whats-new-fable-5-2.md`. That page covers Claude Mythos 5.2 too. The page at `https://platform.claude.com/docs/en/about-claude/models/introducing-claude-fable-5.md` concerns different versions, Claude Fable 5 and Claude Mythos 5, and gives their capabilities, API changes and availability stages.

3. **Confirm the model ID.** Current IDs and context windows for every Claude model, along with pricing and comparative latency, are in the Models Overview at `https://platform.claude.com/docs/en/about-claude/models/overview.md`.

4. **Revise the prompts.** Prompting Claude Fable 5.2, at `https://platform.claude.com/docs/en/build-with-claude/prompt-engineering/prompting-claude-fable-5-2.md`, supplies prompt text and advice for both Claude Fable 5.2 and Claude Mythos 5.2. One of its topics matches a migration directly: instructions and harnesses written for earlier models. The others are effort, early stopping, approvals, code ownership, progress updates, subagents, built-up caution, and reports and refusals. The guide also says in what order to apply its advice.